Tool results are the exception to the refusals that a paused agent triggers on a self-hosted Claude Managed Agents server. The server goes on accepting them during the pause, unless the request that carries them also contains an interrupt. Three other kinds of request are turned away: new sessions, messages and tool confirmations. Each of those receives an HTTP `400` error, and the `error.details.error_code` field in that error is `agent_paused`.